**Decision guide: may `quote-build` quote against this recommendation?**

The intake form in the claude-for-manufacturing plugin separates the `recommendation` that `customer-inquiry-intake` scores from the decision an estimator makes. The intake form contract tells `quote-build` how to read each combination. Check the fields in turn.

1. **Is `hard_disqualifier_stopped` true?** The plant cannot build the job as specified. Quote only on an explicit override, and put the disqualifying constraint on the exclusions list.

2. **Is `recommendation` set to `no_bid`?** That does not block. It is advice and not a decision, so quoting goes ahead if the estimator says to.

3. **Is `recommendation` set to `partial`?** Look at `line_recommendation` on each line, then quote every line whose decision is not `declined`.

4. **Is `bid_decision_reset` set?** The estimator's earlier confirmation no longer holds. Handle the form as `draft` and name what changed.

5. **Is `bid_decision_state` still `draft`?** Gate 2, the estimator's bid/no-bid confirmation, has not been passed. Quote only on the estimator's instruction in the run, and note on the quote that it proceeded on an unconfirmed recommendation.

6. **Is `recommendation_provisional` true?** The recommendation was scored on what is known while questions remain open. Quote if the estimator says to, and write on the quote which answers had not yet arrived, since the price rests on them as assumptions.

More than one condition can apply at once. The contract's worked example has all three of these values:

```yaml
recommendation: bid
recommendation_provisional: true
bid_decision_state: draft
```

If the estimator tells `quote-build` to proceed on such a form, the quote needs both notes: that the recommendation was unconfirmed, and which answers were still outstanding.